**Signing in to an Amazon Bedrock proxy with an identity provider**

Users in an organization managed in Anthropic's Enterprise Admin Console gained a way to sign in to an Amazon Bedrock proxy through an identity provider on December 3, 2026, in Claude Code 2.1.336. The setup has two parts, in order. First, an admin must register the callback address, which is `/gateway-sign-in/callback`. After that, the user runs `/login` in Claude Code.